Three problems pulled a Texas nonprofit's people away from food. Roughly a quarter (about 25%) of inbound pounds were non-nutritious items such as pool floats, bicycles and paper goods, which took hours to sort. Saying yes to every requested delivery time created overtime for the drivers and operations personnel who served 96 partner agencies. Records on donors, email and volunteers were split across platforms with gaps between them. A Claude customer case study presents these as the challenge at Montgomery County Food Bank, where 96% of donations go directly to programs.